Reference material for a "just give me the number" question is safer in front of the question than behind it. Take a payroll helper that asks for a total and then appends the overtime rules as a separate system entry in `messages`. On Claude Sonnet 5.6, that ordering can produce an incorrect result when only the calculation's outcome is requested. Writing the rules first and the question second, within one user message, is the recommended arrangement. The limitation concerns mid-conversation system messages in the Claude Messages API that carry instructions or reference text directly after such a question.